**A ready-made trigger set for checking code against project guidelines**

Checking code against project guidelines and best practices calls for a Claude Code agent at three moments. When a user has implemented a feature and asks whether it looks good, the agent reviews the recent diff and reports findings. When the assistant has just written new code, a self-review runs before the task is declared done. When the user signals readiness to open a pull request, the full diff is reviewed first. Together these make up the code review agent template in `triggering-examples.md`, from the agent-development skill of Anthropic's plugin-dev plugin.